Microsoft Dataverse is the data platform that sits behind Dynamics 365 and Power Platform. The listing for the Microsoft Dataverse plugin, found in the Claude plugin marketplace on claude.com, calls it "the enterprise-grade data platform behind Dynamics 365 and Power Platform." The plugin takes its name from the platform, and its job is to connect AI coding agents to Dataverse.